**Which tools does the Wealth.com plugin give Claude?**

The Wealth.com plugin, which brings estate-planning intelligence into Claude for financial advisors and their teams, provides nine tools. Its Claude marketplace listing names them as follows:

```
find_client
get_clients
get_estate_risks
get_estate_snapshot
get_executive_summary
get_extraction_result
get_lookback_report
list_documents
upload_extract_document
```

Six of the names begin with `get_`, and the other three are `find_client`, `list_documents` and `upload_extract_document`. Several names echo the plugin's stated capabilities, which include client lookup, estate snapshots, risk analysis, executive summaries, Annual Tax Lookback reports and document intelligence.